"Were we allowed to make new keys before, or am I misremembering?" asks a contractor who is building a prototype for a media company. Devon, the administrator, shares the admin role with three colleagues and does not know whether anyone touched that permission.

Devon can look in the Claude API's activity feed with `GET /v1/compliance/activities`. He finds `ClaudeOrganizationSettingsUpdated` activities and scans their `updates` arrays for an entry whose `type` is `api_key_creation_enabled`. That entry records a change to the organization setting that allows members to create new API keys.

```json
{
  "type": "api_key_creation_enabled",
  "current_value": false,
  "previous_value": true
}
```

The `previous_value` field holds the setting as it stood immediately before the change, and `current_value` holds it immediately after. Either field is an optional boolean or null.